At a news-aggregation company, a nightly job still pulls Claude usage from the legacy reports and then slices the rows with custom scripts. A data engineer wants the slicing done in the query itself.

The Usage and Cost Analytics API on Claude Platform lets usage and cost data be queried by dimensions and filters. Several conditions shape the rewrite:

- Requests need a beta header.
- Credentials are specified per organization type and per platform.
- Date ranges and time buckets have limits.
- Data freshness is documented, which matters when scheduling the job.

A migration table covers the move from the legacy reports. The table, the endpoints and the details of each condition are at `https://platform.claude.com/docs/en/manage-claude/usage-cost-analytics-api.md`. The engineer identifies the right credentials first, then uses the table to convert each existing query.